Overlapping levers are Claude API cost measures that act on the same tokens, and they cannot each deliver their full saving. The standard case is a document inlined in the prompt. Prompt caching would reprice its tokens at the model's cache-read rate, while input hygiene would delete them. Once the document is gone there is nothing left to cache, so the two savings are mutually exclusive and must not be summed.